Contractors helping a board-game retailer with its chatbot get a restricted role on Claude Platform on AWS. The policy denies `Create*`, `Update*` and `Delete*` in the `aws-external-anthropic` namespace, and the owner assumes this stops them from adding or removing the company's AWS KMS key entries.

It covers only part of that. These entries are customer-managed encryption key (CMEK) registrations, and two of their write actions start with other verbs. `RegisterKey` and `DisableKey` match none of those three wildcards, so the deny leaves them untouched; only `UpdateKey` is caught. Closing every write route under `/v1/organizations/external_keys` takes an explicit list:

```text
aws-external-anthropic:RegisterKey
aws-external-anthropic:UpdateKey
aws-external-anthropic:DisableKey
```

These actions are account-scoped, so the `Deny` statement uses `Resource: "*"`.